A reminder for an appointment 100 days away depends on the future date, and the future date depends on today's date. That is the order of the tool calls in the Python example from the Claude Academy course "Claude with Amazon Bedrock". Asked to "Set a reminder to go to the doctor. The appointment is in 100 days", Claude obtains the current date through `get_current_datetime`, computes the later date through `add_duration_to_datetime`, and finishes with `set_reminder`, whose provided implementation only prints output.